**The "checkpoint before risky operations" pattern**

"Checkpoint before risky operations" is a file checkpointing pattern for the Claude Agent SDK in Python and TypeScript. It holds a single checkpoint UUID, the most recent one, and overwrites it whenever a prompt starts a new turn. A checkpoint UUID is the UUID of that prompt's user message. If something goes wrong while you are processing messages, you call `rewind_files()` (Python) or `rewindFiles()` (TypeScript) with the stored UUID right away and break out of the loop. The files return to the last safe state, while the conversation stays intact.